Tomás, a recruiter, drafted an interview plan with Claude in Slack yesterday. Today he opens the Claude web app, scrolls through his recent chats at claude.ai/recents, and cannot find it. He suspects the conversation was lost.

This is how Claude Tag, the Slack integration in beta on Team and Enterprise plans, handles history. Slack and the Claude web app each maintain their own conversation history. A conversation started in Slack is not visible in the Claude chat history, so Tomás should look for the interview plan in Slack, where he began it.

The separation runs in both directions. A job description that he wrote with Claude in the web app last week is not accessible from Slack either. To find any past exchange, he goes back to the platform on which it started.